**Should the backup job still be cut into pieces?**

A small hosting company's operations agent on Claude Managed Agents backs up customer sites. The developer once split each backup into several tool calls so that no call ran past its time limit. Now that the agent can chat while backups run, she considers merging them into one huge call.

The ability to chat comes from async tools, in beta on select models and enabled with `async_tools` set to `{"type": "enabled"}` when the session is created. That setting changes who waits: a script written by the agent waits for the result, which frees the agent. It does not change how long a call may take. Each call keeps its time limit, so a merged backup that exceeds the limit is still too long.

There is one exception. Calls that run as MCP Tasks do not keep that time limit.